**Q: Once PR Steward gets all the checks green, it approves and merges the PR for us, right?**

No. PR Steward is designed not to approve or merge pull requests. Its job on a GitHub pull request is to push commits for review feedback, attempt fixes for failing checks and merge conflicts, and reply to comments. To control what gets merged, set up branch protection and require the approvals that you want before anything merges. That way the approval rule is enforced by your repository, including on pull requests where PR Steward has pushed commits. PR Steward is in public beta on Claude Team and Enterprise plans.